**Q: Our team avoids beta features. How should a per-step hint like "check the linter output first" reach Claude in a tool loop?**

Without the Claude API beta `mid-conversation-system-clear-at-2026-08-21`, put the hint in a `text` block after the `tool_result` blocks, inside the same user message. When a later step needs a different hint, add it the same way and leave the earlier ones in place. A model with preserved thinking, such as Claude Fable 5.2, acts on the newest one.

Leaving old hints matters because preserved thinking checks each `thinking` block against the messages before it. Deleting or rewording a hint already sent is an edit that invalidates later reasoning. For Sonnet 5.5, don't send a reminder after every tool result, in this form or any other.